**Before I promise anyone a Claude Code usage report: who is shut out of the API for it?**

The Claude Code Analytics API needs Admin API credentials, and two groups can't get that access directly.

Organizations on the claude.ai Team plan are the first group, because the Admin API isn't available to them. If the company also has a Claude Console organization, it can use the Admin API with that organization.

Individual Claude Console accounts are the second group. Such an account can't create an Admin API key as it stands. The owner first has to set up an organization on the Organization settings page of the Claude Console, at `platform.claude.com/settings/organization`.